**How stable is the Dreams API?**

*We generate typed clients for the Claude API endpoints we use. If Anthropic changes the dreams endpoints, we'll get the usual deprecation window to update, right?*

Don't count on it. The Dreams API is in research preview, and its request and response shapes are volatile. They may change without the deprecation period that applies to stable endpoints.

That covers calls such as `POST /v1/dreams/{dream_id}/archive` and the `BetaDream` object, which represents the asynchronous job that reorganizes a memory store. Example requests for archiving carry the beta header `anthropic-beta: dreaming-2026-04-21`. For a generated client, it makes sense to keep the dream types isolated so that a change in shape means updating one place.